**Q: Which tripwire exception do I catch in the Claude Agent SDK? Porting guardrails from the OpenAI Agents SDK.**

The ported pattern raises no tripwire exception. In the Python Claude Agent SDK, guardrails become ordinary functions that your run function calls. The input check runs before the client starts and returns early on failure. The output check runs on `ResultMessage.result`, the final answer, once the loop finishes, and overrides it on failure. Here `check_input` and `check_output` are your own functions returning `(allowed, message)`:

```python
from claude_agent_sdk import ClaudeSDKClient

async def run(msg, options, check_input, check_output):
    allowed, rejection = check_input(msg)
    if not allowed:
        return rejection
    messages = []
    async with ClaudeSDKClient(options=options) as client:
        await client.query(msg)
        async for event in client.receive_response():
            messages.append(event)
    final = messages[-1].result
    ok, override = check_output(final or "")
    return final if ok else override
```